# Keeping a one-hour cache after passing your Claude plan's limit

A subscriber who has been enjoying an hour-long prompt cache in Claude Code will see the main conversation's cache lifetime fall to five minutes once the plan's usage limit is exceeded. One-hour cache writes cost more, and usage beyond the limit is charged to you, so Claude Code switches to the cheaper write rate. An explicit choice prevents the drop (v2.1.242 or later):

```bash
export CLAUDE_CODE_PROMPT_CACHE_TTL=1h
```

The trigger for this change is Claude Code starting to spend billed usage credits.